`.autoPager()` is the Claude Java SDK helper that iterates over Message Batches across pages. It is called on the result of `client.messages().batches().list()`, the method that lists batches. A Message Batch is a job of Messages API requests that Claude processes asynchronously. Chaining `forEach` after `.autoPager()` runs a lambda once per batch, as in this line that prints each ID:

```java
client.messages().batches().list().autoPager().forEach(b -> System.out.println(b.id()));
```